# The Litigation Counsel Plugin: Purpose and Audience

The Litigation Counsel Plugin, named `litigation-legal`, is part of Anthropic's GitHub repository anthropics/claude-for-legal. It supports in-house litigation counsel who manage a portfolio of matters.

Its design has three layers. A first-run step called the cold-start records the team's risk calibration, dispute landscape and house style, and that record becomes the frame against which every matter is triaged. Uniform intake then converts each new matter into a structured log entry and a history file of its own. Status rollups and deep-dive briefings draw on the log.

The intended user owns many matters at once, most of which outside firms are running. The plugin's README describes it as "a thinking partner, not a matter management system." A department that already uses LawVu, SimpleLegal or Onit keeps those tools, because the plugin does not replace them. It sits alongside them as a structured reasoning layer.

Three roles are named as users. In-house litigation counsel use all of it: intake, triage, status, history and briefings. Associate GCs and Deputy GCs (GC stands for general counsel) use it for portfolio oversight and board reporting rollups. The GC uses it to get quick status on the portfolio or a deep dive on any single matter.

Whichever role is at the keyboard, the README sets the same division of labor: "Every output is a draft for attorney review — cited, flagged, and gated — not a legal conclusion." Reading the documents, applying the user's playbook, finding the issues and drafting the memo fall to the plugin. Reviewing, verifying and deciding fall to a lawyer.